**`server-side-fallback` beta and stored `fallback` blocks**

A `server-side-fallback` beta is what the Claude API needs when a request's history contains `fallback` blocks, the markers placed in a response at each handover between models. This arises on a client that has no client-side refusal fallback middleware, because such a client sends the blocks as they are. A client that has the middleware (beta) strips `fallback` blocks from the history before sending, which lets you store responses unchanged.